Server-side validation of a tool's input is given up in exchange for receiving that input piece by piece, as it is generated. A Python developer who runs a manual tool-use loop over `client.messages.stream(...)` makes this trade per tool, and it suits tools with big arguments such as the full text of a document. The application then has to validate the parsed arguments itself before executing anything. In the Claude API, the tool definition key that turns this on is `eager_input_streaming`.

```python
save_tool = {
    "name": "write_file",
    "description": "Write text to a file at the given path",
    "input_schema": {
        "type": "object",
        "properties": {"path": {"type": "string"}, "contents": {"type": "string"}},
        "required": ["path", "contents"],
    },
    "eager_input_streaming": True,
}
```